**Q: We interviewed the respondent last week and now have a stack of messages. Does the claude-for-legal investigation skill compare them with what he told us, or does it only scan for bad words?**

It is instructed to do both. Under the internal-investigation skill in Anthropic's employment-legal plugin, a document is surfaced if its language contradicts any account already in the investigation log, and Claude is told to flag the specific contradiction and the log entry it conflicts with. The comparison runs against the log, so his interview notes need to be in it. A separate criterion surfaces language that would be sensitive in litigation: discriminatory terms, threats, discussions of protected characteristics or activities, and financial irregularities that match the allegation pattern.